Whether the old key stays published depends on why you are replacing the key that signs agent tokens in self-hosted Claude Managed Agents. If it leaked, it goes at once: the published set holds a new key alone, the web host's cache is cleared, and all servers restart on the new key. If the change is planned, the old key remains available until tokens it signed have expired, and signing switches only after each verifying MCP server or gateway has the new one. The related setting is `published_key_files`.